**I'm building an MCP server that emits a "new email" event. Should the payload contain the whole message body so the agent has everything up front?**

Keep it small instead. Servers implementing MCP Events (`io.modelcontextprotocol/events`, a Beta extension) should send minimal payloads: enough for the client to identify the event and triage it. For an email, that means something like the sender, the subject and an ID.

When the agent decides the event deserves attention, the client fetches the full content with tools, and those follow-up tool calls go through normal MCP authorization. Describe the small payload in the event type's `payloadSchema`, the schema for the data that the event type delivers.